Kwame is building a tutoring service on Claude with one agent for algebra and another for essay writing, and many students use both. He is sketching the design and has a question about organization. If the agents remember things, does it all go into one undivided pile, or is each remembered item tied to something specific?

For Mem0, the persistent memory plugin on the Claude marketplace, the listing answers in one sentence: "Memories are scoped per user, agent, or session." A scope is the unit that a memory belongs to, and Mem0 has these three. In Kwame's design, a user is a student, an agent is the algebra tutor or the essay tutor, and a session is a single sitting. A student's liking for worked examples, for instance, fits the user scope.